**`agent.message` doesn't cover all agent text**

`agent.message` is the Claude Managed Agents (beta) event that carries text from the agent, such as a drafted release note or the outcome of a deploy. In a session with async tools, where the agent keeps working while its tool calls run, a client can't count on this event for all of the agent's text. Code that expects one for every piece of text has to drop that dependency.